To get much faster output from Claude Opus 4.7 at premium pricing, an API request needs three things: the model name, a speed setting, and a header named `fast-mode-2026-02-01`. The two fields look like this:

```
model: "claude-opus-4-7"
speed: "fast"
```

Together, these settings select Anthropic's fast mode research preview, which gained Opus 4.7 support on May 12, 2026, and which Anthropic made available by waitlist.